**What does breakdown-diagnosis lose without a CMMS connector?**

Three things. When the breakdown-diagnosis skill in Anthropic's Claude for Manufacturing plugin runs with no connector to a CMMS (the plant's maintenance management system, such as Limble), it no longer has live asset records, it cannot see open maintenance work orders, and it does not have the current preventive maintenance (PM) plan. It reads the maintenance export in place of the live system. Maintenance history, including technicians' close-out notes, is not on that list of losses, because it comes through in the export.